**Porting a labelling script to AWS**

Farah's media company reaches Claude through Claude Platform on AWS. She inherited a snippet that tags jobs in a self-hosted environment, but it points at `api.anthropic.com` and expects a Claude API key, while she holds AWS credentials.

The operation is Update Work Item, a beta endpoint that merges changes into the metadata of a work item (a unit of work in a self-hosted environment). On Claude Platform on AWS it uses that platform's credentials and a regional host. The request is signed with SigV4 and carries a session token header and a workspace header:

```bash
curl https://aws-external-anthropic.$AWS_REGION.api.aws/v1/environments/$ENVIRONMENT_ID/work/$WORK_ID \
    -H 'Content-Type: application/json' \
    -H 'anthropic-version: 2026-10-21' \
    -H 'anthropic-beta: managed-agents-2026-04-01' \
    --aws-sigv4 "aws:amz:$AWS_REGION:aws-external-anthropic" \
    --user "$AWS_ACCESS_KEY_ID:$AWS_SECRET_ACCESS_KEY" \
    -H "x-amz-security-token: $AWS_SESSION_TOKEN" \
    -H "anthropic-workspace-id: $ANTHROPIC_AWS_WORKSPACE_ID" \
    -d '{"metadata": {"foo": "string"}}'
```